The pitch-deck skill in anthropics/financial-services tells Claude to use real PowerPoint objects when it populates a template. Tables must be actual table objects and never pipe- or tab-separated text, and arrows and shapes are likewise created as PowerPoint objects; the skill's `xml-reference.md` file has the XML patterns for both. The company logo is inserted if the task files include one. If none is available, Claude flags it to the user with "[LOGO NOT PROVIDED - please supply company logo]".